**Q: I keep my investments at Public. Is there any way to see them in Claude?**

Yes. Public Holdings is a connector listed in the plugins section of the Claude marketplace, and its purpose is to bring your Public investment portfolio directly into Claude. The listing sums it up with the tagline "View your Public portfolio, market data and preflight trades." You will find it at claude.com/marketplace/plugins/public-holdings, where the page has an "Add to Claude" link. When you search the marketplace, look for the name Public Holdings.